When a service, a scheduled task, or an SSH session starts Claude Desktop on Windows, the app can end up with administrator rights. This is a possibility with those launch methods, not a certainty. If the app does hold the rights, a device that relies on an OpenSSH client in the user's `AppData\Local` folder can't connect SSH remote sessions through that client, and the card "Ask your IT team to fix the configured SSH program" appears. Running without administrator rights is a condition of the per-user OpenSSH client, which needs Claude Desktop 4.4212.0 or later.